A bank password is neither requested nor seen by Claude when an account is linked, according to Anthropic's November 5, 2026 beta announcement. The person making the connection does the bank sign-in themselves, and they can unlink the account whenever they choose. That is how accounts are connected to and removed from Personal Finance in Claude, which answers questions about a user's money.